**"Action Capabilities" in the system prompt**

"Action Capabilities" is a section to add to the agent's system prompt under the Actions Specification (v2) of the Claude Agent SDK email-agent demo. It tells the agent that it can create interactive action buttons that users click to execute specific operations. It contains three parts: a dynamically loaded list of available action templates, the format for creating actions, and guidelines for using them. Its outline in Markdown:

```markdown
## Action Capabilities

### Available Action Templates:

{INSERT LIST OF TEMPLATES HERE - dynamically loaded}

### How to Create Actions:

### Guidelines:
```